# Design note: a dashboard for `ReportFindings` data

Our review dashboard, written against the TypeScript Agent SDK, displays the input that Claude gives to Claude Code's `ReportFindings` tool. That tool exists so code-review findings travel as a structured list that Claude Code can render, in place of printed text, and it needs Claude Code v2.1.196 or newer. These are our display decisions.

**Ordering and size.** Rows stay in the order received, since findings already run from most to least severe. The table is sized for 32 rows, the maximum for one call. An empty `findings` array means none survived, and it gets a "no findings" message.

**Effort badge.** The optional `level` value (`"low"`, `"medium"`, `"high"`, `"xhigh"` or `"max"`) is captioned "reported effort". Claude supplies it, Claude Code never checks it against the effort level the review used, and the two can disagree.

**Optional columns.** Each of these may be missing, so every column tolerates a blank:

| Field | Content | Minimum Claude Code |
|---|---|---|
| `short_summary` | label of up to 60 characters for compact display | v2.1.212 |
| `category` | short kebab-case slug, such as `test-coverage` or `correctness` | v2.1.199 |
| `severity` | `"important"`, `"pre_existing"` or `"nit"` | v2.1.328 |

**Verification and fix status.** A blank `verdict` is expected on inline-only reviews. The field holds `"CONFIRMED"` or `"PLAUSIBLE"` when a verify pass ran. `outcome` is set solely when findings are reported again after fixes were applied, so a first report shows nothing there. A re-report can show `"fixed"`, `"skipped"` or `"no_change_needed"`.